The `compaction` block returned by compaction on demand closes off both compaction methods when it shares a Claude Messages API conversation with a running or late async tool result. The API rejects the `compaction` parameter because of the async results, and it rejects compaction at a token threshold on a request that has the block. To use the parameter again, turn the async calls into ordinary calls, each with one final result. That edit invalidates the prompt cache from the first edited message on and can fail the prefix check when responses have thinking blocks.